Claude Platform on AWS currently lacks several capabilities despite using Claude API endpoints directly. Among them are fast mode, OpenAI-compatible API endpoints, linked billing (beta), workload authorization grants (beta), and MCP tunnels. For MCP, the practical effect is that the platform supports only MCP servers that are exposed over the public internet.